**Here's my wrinkle: the same file sets up Claude and also calls our inventory service with `httpx`. How should the imports look once `anthropic` is on 1.x?**

Import both packages, and convert only the objects that go to the SDK. The `anthropic` Python SDK 1.x needs its HTTP objects from `httpx2`, the maintained fork of `httpx`, while the inventory calls can keep the library they already use:

```python
import httpx
import httpx2
from anthropic import Anthropic

client = Anthropic(timeout=httpx2.Timeout(60.0, connect=5.0))
inventory_http = httpx.Client()
```

The shortcut `import httpx2 as httpx` is meant for modules where the SDK is the sole user of `httpx`. In your project both packages stay in the declared dependencies: `httpx2>=2.0` for the direct import, and `httpx` for the inventory service.